**`claude_tag_categories[]` filter**

`claude_tag_categories[]` is a filter on `GET /v1/organizations/analytics/user_usage_report`, the legacy Claude API per-user token report for Claude Enterprise organizations. It limits results to Claude Tag (Claude in Slack) usage in the chosen spend categories. Five values are accepted: `dm`, `engaged`, `monitoring`, `proactive` and `scheduled`. Usage that has no category never matches the filter. For separate values per category, add `group_by[]=claude_tag_category`.

```
GET /v1/organizations/analytics/user_usage_report?starting_at=2026-03-01T00:00:00Z&claude_tag_categories[]=dm
```